**Implementing `list_tools()` in a Python MCP client**

`list_tools()` is the method of a custom Python client class for the Model Context Protocol (MCP) that gets all available tools from the MCP server. It accesses the session, which is the MCP Python SDK's connection to the server, awaits the session's built-in `list_tools()` function, and returns the `tools` attribute of the result as a `list[types.Tool]`.

```python
async def list_tools(self) -> list[types.Tool]:
    result = await self.session().list_tools()
    return result.tools
```